A maintainer tidying the version list of a skill on Claude Platform may want just one entry gone. The request has to say two things: which skill is meant, and which of its versions. Both go in the URL path, the skill ID first and the version last, and the HTTP method is `DELETE`:

```
DELETE /v1/skills/{id}/versions/{version}
```

The Skills API names this operation Delete Version.